**Q: Reviewing a pull request that swaps our usual Anthropic client for something called `AnthropicGoogleCloud`. Is that an official class, and is it stable?**

It's official, but it's in beta. `AnthropicGoogleCloud` is the SDK client for Claude Models on Google Cloud (Anthropic managed), which is the Claude API run by Anthropic and reached through your Google Cloud project. The client handles two jobs for you. First, it resolves your Google credentials. Second, it builds the base URL out of three values: your project, the location, and your workspace ID. For workspace routes, that URL has this shape:

```text
https://claude.googleapis.com/v1/projects/{project}/locations/global/workspaces/{workspace}/invoke
```

The name `AnthropicGoogleCloud` is what Python and TypeScript use. Some other SDK languages name it differently, such as `AnthropicGoogleCloudClient` in C#.